The Language-Optimized AI Development Suite was a product that ChatAndBuild, a no-code AI app development company using Claude, was developing at the time of Anthropic's case study. It was intended to help developers automatically optimize their prompts and agent training across languages. The stated goal was to maximize capability per token.